**What to retest when a catalog writer changes models**

An aquarium supply shop generates product descriptions with Claude Sonnet 5 and has one afternoon to move to Claude Sonnet 5.5. The developer plans to spend it rewriting prompts and to leave the request settings alone.

That plan has the priorities reversed. Prompts written for Claude Sonnet 5 should perform well on Claude Sonnet 5.5 without changes. The setting that shouldn't be carried over is effort, the main control for how much the model thinks and therefore for quality, latency, and cost. Claude Sonnet 5.5's effort levels are recalibrated, so a given level produces a different amount of thinking than the same level did on Claude Sonnet 5.

The afternoon is better spent on a fresh sweep: keep the prompts, run the shop's own evals at several effort levels on Claude Sonnet 5.5, and pick the level from those results.